# Four milestones from no access to a running agent in the browser

Self-hosted Claude Managed Agents includes a console, a webpage that your server serves at its API address. The path to using it passes four milestones, each with a clear sign of completion.

**Milestone 1: access is granted.** Ask your Anthropic account team for access to self-hosted Claude Managed Agents. If a Claude Console organization you belong to has access already, sign in at platform.claude.com and switch to that organization.

**Milestone 2: the console works on one machine.** This step is optional. The release's mock sign-in provider lets you try the console on a single machine in place of administrator-configured sign-in through an identity provider.

**Milestone 3: the team signs in through the identity provider.** An administrator sets this up once, along with HTTPS and the console's address registration. One detail is easy to miss. The console reuses the application registered for the terminal login, the feature that lets developers log in from a terminal. Each token is checked against the first entry of `audiences` in the issuer entry and no other, so that application's audience must lead the list. The milestone is met when **Continue with SSO** signs someone in.

**Milestone 4: an agent answers.** Three stages remain:

1. Under **Agents** in the sidebar, click **Create agent**, choose a starting point such as **Blank agent**, name it, and click **Create agent**.
2. Click **Start session** on the agent's page, select an environment that a worker is polling, and click **Create session**. A worker is what runs a blank agent's built-in tools, such as `bash`.
3. Type a message in the box at the bottom of the session's page and send it.